**If I delegate billing to someone, will they see all our organization settings?**

*I want our finance lead to handle billing in Claude Enterprise through a custom role, but I always thought admin access meant seeing every settings page.*

Admin permissions granted through a custom role don't work that way. A Claude Enterprise member sees only the sections of Organization settings that their admin permissions cover, and everything else is hidden from their settings. Your finance lead would see the sections their permissions include and none of the rest. The access level matters too: a member with view access gets those pages as read-only, with the controls disabled, so they can look without changing anything.